**Stopping unrequested pull requests or picking another starting branch**

By default, a cloud thread in Claude Code Projects branches from the repository's default branch and can open a pull request on its own for a concrete change. If you'd prefer pull requests only on request, or a different starting branch, state that in words. There are two places to put it: the task you send, or the project instructions, which are the brief given to each new thread. The Projects feature is a public beta on the Pro, Max, Ultra, Team, and Enterprise plans.